"Your URL didn't respond" is the message Slack shows when it refuses to save an Event Subscriptions Request URL because nothing was listening on the tunnel. Anyone setting up Anthropic's Slack × Claude Managed Agents bridge avoids it by running `bun run dev` before pasting the URL, so that the bridge is already up. The timing matters because the act of saving makes Slack test the address at once, with a POST known as `url_verification`.